# Look-alike fields on a Managed Agents session

Several fields on a Claude Managed Agents (beta) session object come in pairs whose names suggest that they work alike. This comparison sets out how each pair differs.

| Pair | First field | Second field |
| --- | --- | --- |
| Active time | `usage.active_seconds`: time with at least one thread running, overlap counted once | `stats.active_seconds`: each thread's own active time, summed |
| Cache activity | `usage.cache_read_input_tokens`: tokens read from the prompt cache | `usage.cache_creation`: cache-creation tokens, split by lifetime |
| Cache lifetime | `ephemeral_5m_input_tokens`: the 5-minute lifetime | `ephemeral_1h_input_tokens`: the 1-hour lifetime |
| Server tools | `web_search_requests`: priced into list cost per request | `web_fetch_requests`: unmetered, reads `0` |

**Active time.** The parent object decides the meaning. When threads run concurrently, the `stats` figure includes the shared time once per thread, and the `usage` figure includes it only once. Runtime cost is priced on the `usage` duration, so label the two columns differently in any report.

**Cache fields.** Both `ephemeral_` counters live inside `usage.cache_creation`, so they describe cache creation and not cache reads. The default time to live (TTL) of a cache entry is 5 minutes. Back-to-back turns within that window get cache reads, which lower the per-token cost by an amount that depends on the model's cache-read price.

**Server tools.** Both counters belong to `usage.server_tool_use`, which counts server-executed tool requests for pricing. Web fetch has no per-request charge, so its counter can't serve as a measure of how often the agent fetched a page.